**Q: My C# Managed Agents loop freezes while a custom tool runs a long build. Is that expected?**

Yes. Claude Managed Agents (under `client.Beta` in the C# SDK) delivers session events through a stream, and a loop shaped like the one below handles them in order:

```csharp
await foreach (var e in stream.Enumerate())
{
    // answering a tool call inline here holds up the next event
}
```

Such a loop answers one call at a time. While it waits on your custom tool, which is code your client runs for the agent, or on a person deciding whether to approve a paused call, it reads nothing else from the stream. Move slow tools and approvals into their own tasks so that the `await foreach` over `stream.Enumerate()` keeps reading while that work finishes.